A government web page naming the applicant is required from public bodies and public universities, and both can omit the finance figure and majority owner. Universities, public or private, must provide an accreditation ID and can leave out the registration number, whereas a public body can drop the registration details entirely. Registration details remain due from a separate legal entity and from a lab, enterprise or fund that a government owns or controls. These adjustments belong to Anthropic's application for Enterprise Frontier Safeguards, which is in beta.